An integration that reads cloud-run sessions through the Compliance API has two budgets to stay within: the shared 600-requests-per-minute limit and an additional budget, both tracked per parent organization. That extra budget belongs to the remote session endpoints. Reading sessions that ran on users' own machines involves just the shared limit, since the local session endpoints carry no second budget.